# Guide for CLI authors: one person, several machines

Command-line tools get installed on laptops, workstations, and remote servers, often by the same person. When such a tool uses signing in with Claude, a Beta Service, three behaviors shape what its author should build.

## Recognizing the person

The ID token's `sub` claim identifies the person's Claude account within the tool's OAuth app, and it is stable there, so every machine sees the same value. Compare it with case preserved, allow up to 255 ASCII characters, and don't try to extract meaning from it. The value is pairwise: if the same developer also ships a companion desktop product under a separate OAuth app, that app gets a different `sub` for the same account.

## Confirming that access continues

An ID token goes stale quickly. When the tool needs a current one, for instance to check that the person's access hasn't ended, it sends a token request with `grant_type` set to `refresh_token` and the `refresh_token` that it holds. The tool has such a token only if the sign-in included the `offline_access` scope.

## Expecting a machine to lose its tokens

Suppose that the person signs in on a laptop on Monday and on a server on Tuesday, each time with `offline_access` and nothing but sign-in scopes (`openid`, `email`, `profile`, `offline_access`). Tuesday's sign-in can end Monday's tokens, even though they are on a different device. The laptop's refresh token stops working when the server exchanges its authorization code. The laptop's access token stops within a few minutes.

The tool should therefore handle a refresh token that has stopped working on a machine where the person did nothing, and offer a fresh sign-in there.